**Adapting the one-call Claude tool pattern to a reminder tool**

Ring 1 of Anthropic's "Build a tool-using agent" tutorial schedules a calendar event with one tool call on the Claude Messages API. A developer who wants a reminder tool in Python can sort the program into parts to rewrite and parts to keep.

**Rewrite the tool definition.** The JSON Schema keywords from the calendar example carry over: string formats for timestamps and email addresses, an array with `items`, a nested object, an `enum`, and an integer with a `minimum`.

```python
tools = [{
    "name": "create_reminder",
    "description": "Create a reminder, optionally repeating.",
    "input_schema": {
        "type": "object",
        "properties": {
            "due": {"type": "string", "format": "date-time"},
            "recipients": {"type": "array", "items": {"type": "string", "format": "email"}},
            "repeat": {
                "type": "object",
                "properties": {
                    "frequency": {"enum": ["daily", "weekly", "monthly"]},
                    "count": {"type": "integer", "minimum": 1},
                },
            },
        },
        "required": ["due"],
    },
}]
```

**Keep the setup.** After `import anthropic`, the line `client = anthropic.Anthropic()` creates the client. No key appears in the code, since `ANTHROPIC_API_KEY` is read from the environment.

**Keep the request settings.** Ring 1 makes two `client.messages.create` calls, one that obtains the tool call and one that returns the result. Both pass `model="claude-opus-5-6"`, `max_tokens=1024`, `tools=tools` and `tool_choice={"type": "auto", "disable_parallel_tool_use": True}`. They differ in `messages` alone.

**Keep the ending.** With the second call's response stored as `followup`, the user-facing answer is found by looking for the block whose type is `text`:

```python
final_text = next(block for block in followup.content if block.type == "text")
print(final_text.text)
```